An access token is what a Claude Console organization should use for sensitive actions, a group of operations that includes inviting members. The switch came on January 7, 2027, when API keys lost the default ability to perform those actions. Code that invited members with an API key should authenticate with an access token instead.